**Q: I'm building a Zoom app that posts Team Chat messages as a user, with no bot involved. Which permissions do I need, and do they show up on their own?**

They don't appear on their own, so you add them by hand. The Team Chat environment setup guide in the Zoom plugin (`partner-built/zoom-plugin` in the anthropics/knowledge-work-plugins GitHub repository) covers this case under the Team Chat API, which handles user-level messaging. Open your app's **Scopes** page and manually add four scopes, the named permissions your app requests:

- `chat_message:write` lets the app send messages.
- `chat_message:read` lets it read messages.
- `chat_channel:read` lets it list channels.
- `chat_channel:write` lets it create and manage channels.

The Chatbot API works differently, because its scopes are added automatically when Team Chat Subscription is enabled.